When an employee's start date arrives and chat and Cowork still appear as separate options, the step to take is refreshing the Claude app. There is no software to install for the change. This applies to Claude Enterprise users getting the combined experience called unified Claude.